# Sending a raw JSON schema from the Claude PHP SDK

Structured outputs make Claude's response follow a JSON schema that travels with the request. When that schema comes from a file, an OpenAPI spec or runtime code, the PHP SDK accepts it as an ordinary associative array.

Two classes are needed, and both live in the `Anthropic\Messages` namespace: `OutputConfig` and `JSONOutputFormat`. The array goes to `JSONOutputFormat::with()` as `schema`, and the result goes to `OutputConfig::with()` as `format`. The finished object becomes the `outputConfig` named argument of `$client->messages->create()`. Named arguments in this SDK are camelCase, so the token limit is written `maxTokens`. Claude Opus 5.6 can be selected with the string `'claude-opus-5-6'`.

```php
use Anthropic\Messages\OutputConfig;
use Anthropic\Messages\JSONOutputFormat;

$client = new Client();

$message = $client->messages->create(
    maxTokens: 1024,
    messages: [
        [
            'role' => 'user',
            'content' => 'Extract the key information from this email: '
                . 'John Smith (john@example.com) is interested in our Enterprise plan '
                . 'and wants to schedule a demo for next Tuesday at 2pm.',
        ],
    ],
    model: 'claude-opus-5-6',
    outputConfig: OutputConfig::with(format: JSONOutputFormat::with(schema: [
        'type' => 'object',
        'properties' => [
            'name' => ['type' => 'string'],
            'email' => ['type' => 'string'],
            'plan_interest' => ['type' => 'string'],
            'demo_requested' => ['type' => 'boolean'],
        ],
        'required' => ['name', 'email', 'plan_interest', 'demo_requested'],
        'additionalProperties' => false,
    ])),
);

$textBlock = array_find($message->content, static fn ($block): bool => $block instanceof \Anthropic\Messages\TextBlock)
    ?? throw new \RuntimeException('Expected a text block in the response.');
$contact = json_decode($textBlock->text, associative: true);
var_dump($contact);
```

The JSON arrives as text inside a content block. `array_find()` picks out the `TextBlock` from `$message->content`, and the `??` clause throws a `RuntimeException` when no such block exists. `json_decode()` with `associative: true` then turns the text into a PHP array. For this email the array has four entries: `name` is `"John Smith"`, `email` is `"john@example.com"`, `plan_interest` is `"Enterprise"` and `demo_requested` is `true`.